Amara runs a research chat product for market analysts. A report can take the agent a long while, and analysts often remember something midway, such as a competitor that should be included. Her current interface disables the text box until the run ends, so they jot notes elsewhere and wait.

The Claude Agent SDK's streaming input addresses both needs here. It lets an application provide additional context that Claude needs without waiting for Claude to ask for it. It also lets a chat interface send users' follow-up messages during long-running operations.

`AskUserQuestion`, the SDK's clarifying-question tool, works the other way round: Claude generates the question and the user replies. Since the analyst is volunteering information unprompted, Amara uses streaming input, keeps the text box active, and passes each follow-up message along while Claude works.